**Q: I've been assuming Claude Code keeps registering plugin components the whole time it's running. That's how it works, right?**

No. According to the component-patterns reference in the plugin-structure skill of Anthropic's plugin-dev plugin, "Component registration happens during Claude Code initialization, not continuously."

Registration is the step that makes a plugin's components, such as its commands, agents and skills, available to Claude Code. It is the fourth of five steps in the discovery phase at startup. Before it, Claude Code scans the enabled plugins, finds their components in default and custom paths, and parses their definitions. After it, Claude Code starts MCP servers and registers hooks. Using a component later on belongs to a separate phase, which the reference calls activation.